A warehouse inventory agent runs Claude's tool requests with its own batching logic. The developer has the outputs in hand but is unsure how to pass them back and get a final written answer.

The manual pattern for parallel tool use with the Claude API's Python SDK builds one `tool_result` per call, appends the assistant turn plus one user message, and sends another request. Below, `response` is the earlier reply from `claude-opus-5-6`, `tool_uses` holds its `tool_use` blocks, and `run_tool` is the developer's own function:

```python
tool_results = []
for tool_use in tool_uses:
    result = run_tool(tool_use)
    tool_results.append(
        {"type": "tool_result", "tool_use_id": tool_use.id, "content": result}
    )

messages.extend(
    [
        {"role": "assistant", "content": response.content},
        {"role": "user", "content": tool_results},
    ]
)

final_response = client.messages.create(
    model="claude-opus-5-6", max_tokens=1024, messages=messages, tools=tools
)
```

The second request passes the same `tools` as the first, and all results share one user message.